**Could someone show a before and after? I have a Python call for short summaries on `claude-opus-5` with thinking off to keep token use down, and I want the Claude Opus 5.6 version.**

This is the old Messages API call in the Python SDK:

```python
client.messages.create(
    model="claude-opus-5",
    max_tokens=16000,
    thinking={"type": "disabled"},
    messages=[{"role": "user", "content": "..."}],
)
```

On Claude Opus 5.6, drop the `thinking` line and lower the effort level:

```python
client.messages.create(
    model="claude-opus-5-6",
    max_tokens=16000,
    output_config={"effort": "low"},
    messages=[{"role": "user", "content": "..."}],
)
```

Thinking is always on for Claude Opus 5.6, and sending the `disabled` type returns a 400 error. Effort, which sets how much the model thinks, is now your control for saving tokens. If you prefer to keep the field explicit, `thinking={"type": "adaptive"}` is also accepted.